**Q: If I delete a saved server with the MCP Inspector CLI, I figure its API keys stay behind in the secret store and I have to clean them up separately. Right?**

No separate cleanup is needed. The `servers/remove` method deletes two things at once: the entry in the catalog (the Inspector's list of saved servers) and the secrets stored for that entry. Name the entry with `--server`:

```bash
mcp-inspector --cli --method servers/remove --server my-renamed-server
```

The removal happens without connecting to the server, and a running Inspector web client picks up the change. It applies to the writable catalog only, which is the one chosen by `--catalog`, `MCP_CATALOG_PATH`, or the default. Running it with `--config` is refused.